**I run our Google Workspace and was asked to allow the Claude Console for Claude Models on Google Cloud (Anthropic managed). What do I click?**

You need the **Service Settings** privilege. In the Google Admin console:

1. Open **Security > Access and data control > API controls**, then **Manage App Access**.
2. Under **Configured apps**, click **Configure new app**.
3. Enter this client ID, click **Search**, and click the app in the results:

```text
713353885684-ipfv4m15r2hpjl35kb76napu1lghk3mc.apps.googleusercontent.com
```

4. Set **Scope**. To cover everyone, keep the top organizational unit selected. To cover just the holders of `roles/claude.admin`, click **Select org units**, then **Include organizations**, tick their units, and click **Select**. Click **Continue**.
5. Choose **Access to Google data** (**Specific Google data**, **Limited** or **Trusted**) and click **Continue**.
6. Review, then click **Finish**.